**`allowed_invite_domains` has nothing in our SIEM and a null attestation from the Compliance API's Security posture endpoint, status `descriptive`. I logged it as a Match under row 16. Fine?**

That's the wrong bucket, because the control never reaches the decision table. The set-aside rules of the daily check run before any comparison, and rule S4 skips every entry whose `status` is `descriptive`, `not_applicable`, or `not_evaluated`.

With no stored activity, `status` `descriptive`, and `attestation` `null`, `allowed_invite_domains` falls under S4. Record it as set aside. Row 16 (no stored activity, `attestation` `null`, and row 11 not fitting) applies only to controls that remain after the set-aside step.